# Who does what: dividing key and workspace duties

A platform team on Claude Platform on AWS wants one IAM role for encryption key registrations and another for workspaces. The actions divide along route families, and the two roles meet at two points.

**The key registrar** looks after customer-managed encryption key (CMEK) registrations, the list of AWS KMS key ARNs registered for the organization. Under `/v1/organizations/external_keys` it uses `RegisterKey` (`POST`) and `ListKeys` (`GET`). On `/{id}` it uses `GetKey` (`GET`), `UpdateKey` (`POST`), and `DisableKey` (`DELETE`). These calls leave the keys in AWS KMS exactly as they were.

**The workspace operator** works under `/v1/organizations/workspaces`, with `CreateWorkspace` (`POST`) and `ListWorkspaces` (`GET`) on the collection, `GetWorkspace` (`GET`) and `UpdateWorkspace` (`POST`) on `/{id}`, and `ArchiveWorkspace` on `POST /{id}/archive`. Archiving is the only form of removal, as workspaces have no hard delete.

**First meeting point: attachment.** Connecting a registered key to a workspace falls to the operator, because `CreateWorkspace` or `UpdateWorkspace` authorizes it. The operator also needs `kms:DescribeKey`, `kms:Encrypt`, and `kms:Decrypt` on the key being attached.

**Second meeting point: removal.** The registrar's `DisableKey` request is rejected for as long as any workspace uses the key.

To keep the operator from editing registrations, write an explicit deny on `RegisterKey`, `UpdateKey`, and `DisableKey`. Denying `Create*`, `Update*`, and `Delete*` would leave `RegisterKey` and `DisableKey` unmatched, and it would also catch the workspace actions that the operator depends on.